**Do the Claude project tag endpoints get their own rate limit? I need to load 3,000 values into one tag key.**

They count toward your organization's Admin API rate limit, so plan the job around that limit. Each request adds one value or names one project, which means 3,000 values take 3,000 calls to Add Project Tag Value, under `https://api.anthropic.com/v1/organizations/apps`:

```
POST /project_tag_keys/{project_tag_key_id}/values
```

Tagging projects scales the same way, with a separate request for every project. Work out the total request count before you start and pace the run to fit. Project tags in the Claude Admin API are in beta.